Who verifies zero data retention (ZDR) access before eligible customers' traffic moves? It depends on where you run Claude. A company on the Claude API, Claude Models on Google Cloud (Anthropic managed), or Claude Platform on AWS does two things itself: it confirms retention settings and sends a test request. A company on Microsoft Foundry, Claude Models on Google Cloud (Google managed), or Amazon Bedrock gets the confirmation from its Anthropic account team.